`generateToolResponse()` and `generate_tool_call_response()` are two SDK spellings of the same helper on the Claude tool runner, the beta feature that automates the tool-calling loop. Calling it lets your code inspect a tool result before that result returns to Claude. This is how error interception works on the runner: after looking at the result, you can stop the loop early or deal with the error yourself. It is an SDK helper and not an API parameter.